Rashid, an IT administrator at a furniture retailer, notices what looks like a typo in a setup guide: two credential names begin with an extra letter. He is about to fix it while deploying the Claude Customer Support Agent quickstart (anthropics/claude-quickstarts) on AWS Amplify.

The extra letter is deliberate. Under "Advanced settings" in Amplify, the quickstart calls for these three environment variables:

```
ANTHROPIC_API_KEY=your_anthropic_api_key
BAWS_ACCESS_KEY_ID=your_aws_access_key
BAWS_SECRET_ACCESS_KEY=your_aws_secret_key
```

According to the quickstart's README, the "B" goes in front of the AWS keys because AWS doesn't allow keys in Amplify to start with "AWS". The local `.env.local` file uses the same prefixed names. Rashid should enter `BAWS_ACCESS_KEY_ID` and `BAWS_SECRET_ACCESS_KEY` exactly as written, with his AWS access key and secret key as their values, and his Claude API key under `ANTHROPIC_API_KEY`.